Viktor builds an internal tool where users type which model they want mid-conversation. He planned to keep his own list of valid names so that a bad entry wouldn't surface one request later.

Claude Code checks the value at the switch. When the model changes through the Agent SDK `setModel()` method, or through an app such as the Desktop app, Claude Code v2.1.268 or later confirms the model ID with the provider the first time the session switches to it. The confirmation runs on every provider. An ID the provider doesn't offer is refused at the switch instead of failing on the next request. The exception is an ID that Claude Code accepts locally, as it does for a custom model option.

A switch from a device connected through Remote Control differs: on the Anthropic API, Claude Code checks the value locally and sends no request.